**Q: What triggers the customize skill in regulatory-legal, and does it take arguments?**

The customize skill in the regulatory-legal plugin, part of Anthropic's claude-for-legal repository, is meant for requests like "change my [thing]", "add a regulator", "update my watchlist", "edit my threshold" or simply "customize". These phrases appear in the skill's description as the cues for using it. You can also type `/regulatory-legal:customize` directly.

Its argument is flexible. You can give the name of a profile section, or describe in your own words what you want to change. The skill's hint reads:

```
argument-hint: "[section name, or describe what you want to change]"
```

So either a section name such as "Policy library" or a plain request such as "add a regulator" fits.